A subagent that gets stuck in a Claude Managed Agents (beta) multiagent session cannot ask the configured guidance model for help, because roster agents have no access to it. Only the primary thread can consult that model. It also stands outside the roster from the coordinator's side, absent from `list_agents` results and impossible to message with `send_to_agent`. The model with this separate status is the advisor, set by the `advisor` member of the `multiagent` block.